Creating a custom animated background for Claude Desktop and sharing it with others is free with one plugin in the Claude marketplace. Its listing puts the option this way: "Or make your own for free and share it." That plugin is Backdrop, an open gallery of animated backgrounds made by BasaltLabs, whose backgrounds move behind the chat in the Code tab.